**Surely it makes no difference how past tool results are grouped in the history? Claude gets the same data either way.**

The data is the same, but the grouping matters. In the Claude Messages API, the conversation history you send influences whether Claude keeps making parallel tool calls, that is, several `tool_use` blocks in one assistant turn. If such a turn is answered by a string of user messages, each holding a single `tool_result`, the pattern "teaches" Claude to avoid parallel calls, and parallel tool use drops. One user message that carries every result from that turn maintains it.

Badly formatted results are the most common reason parallel calls go missing. Gather the results, match each to its call with `tool_use_id`, and append them together.